`workflowSizeGuideline` is the Claude Code settings key for the size guideline, the agent count Claude aims for in dynamic workflows. You can place it in any settings file, pick a value under the Dynamic workflow size setting in `/config`, or run:

```
/config workflowSizeGuideline=small
```

A value in a settings file takes precedence over `/config`, and Claude Code hides the `/config` row for as long as a settings file supplies one. Changes apply from the next prompt.